A typo in a server address or variable name cannot be corrected in place once a secret is saved for a Claude Managed Agents (beta) end user. The route is to archive that credential and create a replacement with the right value, because the identifying fields `mcp_server_url` (MCP credentials) and `secret_name` (environment variable credentials) are immutable. A second constraint concerns capacity: each vault, the container that holds these credentials, takes no more than 20.